**Which headers does the List chats endpoint of the Compliance API take? I'm setting up my HTTP client and want the request right the first time.**

The Compliance API's List chats endpoint, `GET /v1/compliance/apps/chats`, lists chat metadata for compliance review, and it has two listed request headers. The first is `anthropic-version`, a string such as `2026-10-21`. The second is `x-api-key`, also a string, which is optional on this endpoint. A request without `x-api-key` can carry the compliance API key as a Bearer token in the `Authorization` header, as this call does:

```bash
curl https://api.anthropic.com/v1/compliance/apps/chats \
    -H 'anthropic-version: 2026-10-21' \
    -H "Authorization: Bearer $ANTHROPIC_COMPLIANCE_API_KEY"
```